**Q: I heard public defenders can get Claude at a discount. Is that real?**

Yes, for those that qualify. Qualifying legal aid clinics, public defenders and nonprofit legal services organizations can gain access to significantly discounted pricing through the Claude for Nonprofits program. Anthropic described this in its "Claude for the legal industry" announcement, where it said that legal services are out of reach for many people and small businesses and that the gap is widening. The company said it is working with the Free Law Project, the Justice Technology Association, and other legal aid and public service organizations to help make legal services more affordable and available.